**Choosing a model for a dense architecture diagram**

A platform engineer, Yuki, wants Claude to map fourteen services, their queues and their databases in one interactive diagram inside the chat. Before writing the request in the desktop app, she has to decide which model to use.

The diagram would be a custom visual, an inline diagram or chart that Claude builds from scratch for the question at hand. Opus performs the best at visualization tasks, so Anthropic recommends choosing a more intelligent model when the visual is complex. Yuki should select Opus, describe the services and their connections, and write, "Draw this as a diagram."

Custom visuals are in beta, so quality and complexity will vary, and Claude may not always generate a visual when she expects one. They are available to all Claude users on web and desktop, in both chat and Cowork.